The Datadog connector is an integration listed on Claude's marketplace at claude.com. Its listing gives its purpose in one line: "Debug and resolve issues using Datadog telemetry." Once added to Claude, it lets users analyze, investigate and act on their Datadog telemetry directly from Claude, with requests phrased in natural language.